Present, absent or unusual: Claude notes one of these for each clause while measuring it against an organization's playbook or generic standards. The minimum coverage is 12 categories. Payment terms, force majeure, assignment and insurance are among them, as are governing law and dispute resolution, term and termination, and representations and warranties. The remaining five are confidentiality, data protection, IP ownership, indemnification and limitation of liability. This list is set by the review-contract skill of Anthropic's Legal Productivity Plugin.